# Worked example: one Claude plugin, three recipients

Maya is on a Claude Team plan and has created a plugin for drafting weekly reports. She wants three people to have it: Tom, who is a member of her organization; Priya, a new hire who hasn't joined the organization in Claude yet; and Leo, a friend who uses Claude on a personal plan.

**Tom.** Maya opens the desktop app, goes to her plugins list (on the web it is `claude.ai/customize/plugins/yours`), and picks **Share** from the plugin's menu. She could also have opened the plugin and selected **Share** at the top of its page. She adds Tom by name and confirms. Tom sees a notice in claude.ai that Maya shared the plugin, and it appears among his plugins. He can view it, turn it on or off, and use it, but he can't alter its contents. It stays in his list while Maya keeps sharing it.

**Priya.** Maya enters Priya's email address in the same dialog. Because Priya isn't a member, she is first invited to join the organization. That step is possible because Maya's organization lets members send invitations; it depends on that permission.

**Leo.** **Share** reaches only members of Maya's organization, and Leo, on his personal plan, isn't one of them. Maya sends him the `.plugin` file instead, and a zip of the plugin would work as well. Leo adds it with **Add > Upload plugin**, and it becomes a separate plugin on his own account. Maya would use the same method for someone who belongs to a different organization.